With Resumable Messages (beta), where a single Claude turn may run across multiple Messages API requests, the API can end a request at its server timeout or before it. The response then reports the beta stop reason `server_timeout` in `stop_reason`, and its content counts as truncated. Whether to resume depends on `stop_details.resumption`: resume the turn when its type is `available`.